# FAQ: naming, finding and replacing models on Claude Platform on AWS

Claude Platform on AWS is the Anthropic-operated way to use the Claude API through an AWS account.

**What string goes in the `model` field?**

Use the same ID you would send to the first-party Claude API, such as `claude-opus-5-6`. Bedrock-style ARNs and `anthropic.` prefixes do not exist on this platform.

**Which models can I call?**

There are four families:

- Fable: `claude-fable-5-2`, `claude-fable-5-1`, `claude-fable-5` (Claude Fable 5.2, 5.1, 5)
- Opus: `claude-opus-5-6`, `claude-opus-5-5`, `claude-opus-5`, `claude-opus-4-8`, `claude-opus-4-7`, `claude-opus-4-6`, and `claude-opus-4-5` (Claude Opus 5.6, 5.5, 5, 4.8, 4.7, 4.6, and 4.5, which is deprecated)
- Sonnet: `claude-sonnet-5-6`, `claude-sonnet-5-5`, `claude-sonnet-5`, `claude-sonnet-4-6` (Claude Sonnet 5.6, 5.5, 5, 4.6)
- Haiku: `claude-haiku-5-5`, `claude-haiku-4-5` (Claude Haiku 5.5, 4.5)

**Do prompts have to be shorter than on the first-party API?**

No. Each model's context window is the same size on both.

**How long after a first-party launch does a new model show up?**

Typically it arrives that same day.

**Is there a separate AWS retirement calendar to watch?**

There is not. Deprecation and retirement on Claude Platform on AWS follow the first-party Claude API's lifecycle schedule, so the first-party model deprecation dates are the ones to track.

**Can a tool update my code when I change models?**

Claude Code can perform the migration through its `/claude-api` command:

```text
/claude-api migrate this project to the latest Claude Opus model
```